Two developers on a food-truck ordering bot disagree about which Claude models can return replies in a fixed data shape. One remembers a list from an old slide deck, and the other has a screenshot of a different chart. Both are saved copies that may have gone stale.

The Claude Models API settles this with live data. The feature in question is called structured outputs, and each model record carries a `capabilities` object that reports support for it. With the Python SDK, where `client` is the API client, list the models and test each one:

```python
[m.id for m in client.models.list()
 if m.capabilities and m.capabilities.structured_outputs.supported]
```

The `m.capabilities and` guard is needed because `capabilities` can be `None`. Questions about effort or thinking are answered the same way, for example with `capabilities.effort.max.supported` or `capabilities.thinking.types.adaptive.supported`, rather than from a cached table.